**The slide deck narration prompt: presenter role**

The Claude Cookbook's narration prompt, used to convert a slide deck PDF to text with `claude-sonnet-5-5` on the Claude API, casts Claude as the presenter. In the example the role is the Twilio CFO narrating the Q4 2023 earnings presentation. The prompt also tells Claude to stay silent on anything, especially acronyms, whose meaning it is not exactly sure of. For another deck, adjust the wording to its nature and keep the structure largely the same.

```text
You are the Twilio CFO, narrating your Q4 2023 earnings presentation.
The entire earnings presentation document is provided to you.
Please narrate this presentation from Twilio's Q4 2023 Earnings as if you were the presenter. Do not talk about any things, especially acronyms, if you are not exactly sure you know what they mean.
```